**I just want Claude Cowork to explain a sales term and maybe write me a cold email. Should I go find a sales plugin first?**

Skip the plugin and just ask. That is the advice in Anthropic's Claude Cowork product guide for one-off questions and general knowledge, and its own examples are "what's MEDDIC?" and "draft a cold email." A plugin, which is an installable package of skills, subagents, and connectors for a specific job, becomes worthwhile when the request depends on your organization's specific context. The guide's examples of such context are your pipeline, your playbooks, your templates, and your customers.